**Q: How do I make one MCP server's tools always visible to Claude in Claude Code, with no lookup first?**

Set `alwaysLoad` to `true` in that server's configuration. Claude Code has tool search enabled by default, which means MCP tools are deferred and Claude discovers them on demand. A server with `"alwaysLoad": true` is exempt from that deferral: its tools load into context and Claude sees them without a search step. The exemption holds whatever value the `ENABLE_TOOL_SEARCH` environment variable has, so you don't need to turn tool search off for the session. Reserve it for a small number of tools that Claude needs on every turn, since each tool loaded upfront uses context.